**Asking Claude about your inbox in plain language**

Looking up what a colleague wrote can be as simple as typing "What did Sarah say about the project deadline?" A search reads like "Find emails about the Q4 budget review", and a writing request like "Draft an email to the sales team about next week's review". Later messages in that conversation can dig for detail, pull up related threads, or condense a long exchange. Requests like these work when Claude's Gmail connector is turned on for the conversation.